# Recipe: find plugins that ignored a new marketplace default

**Problem.** You changed a marketplace's default installation setting in your Claude Enterprise organization, and some organization-owned plugins did not follow it.

**Cause to check.** A plugin follows the default only while it has no organization-wide setting of its own. Once someone writes the `organization` target through the Plugins API, `organization_installation_preference_inherited` becomes `false`. That happens even when the value written was the same as the default at the time.

**Steps.** Use an Enterprise Admin API key with `read:plugins`, plus `write:plugins` for the last step.

1. For each plugin, call `GET /v1/organizations/plugins/{plugin_id}/installation_settings` with the `target_type` filter set to `organization`. A returned setting means that the plugin has stopped inheriting. An inheriting plugin has none to return.
2. To see the full picture, drop the filter or use `rbac_group` for group settings alone. Unfiltered results contain each group's setting and the organization-wide one if present, sorted by `created_at` descending. The Python SDK iterator requests further pages by itself:

   ```python
   settings = client.organization.plugins.installation_settings.list(
       "plugin_01Hq3vX8kZcN2mB7pR4tY9wL"
   )
   for setting in settings:
       print(setting.installation_preference)
   ```

3. Send `DELETE /v1/organizations/plugins/{plugin_id}/installation_settings/organization` for each plugin that should inherit again. Its group settings stay as they are.

**Errors along the way.** Member-owned plugins answer `404` on these endpoints, since their access is expressed as shares; leave them out of the loop. The `{target}` segment accepts the literal `organization` or a group's `rbac_group_` ID, and anything else yields `400`. If you go on to set a group's value, take the ID from `GET /v1/organizations/rbac_groups` (scope `read:rbac_groups`). A group that your organization cannot see there produces `404`.